**Where a subagent's blocking tool calls show up**

A subagent in Claude Managed Agents (beta) may call a custom tool that your system has to run, or make a tool call that a permission policy holds for confirmation. Either one can block until the client answers. In a multiagent session, the server handles the visibility of these events by cross-posting them, and the place where they land is the primary thread.